**Q: My Claude Code hook prints `"decision": "block"` when tests fail. When they pass, do I print `"decision": "allow"`?**

No, because `"block"` is the only value for the top-level `decision` field in Claude Code hook JSON. On failure, exit 0 and print the block with a reason:

```json
{
  "decision": "block",
  "reason": "Test suite must pass before proceeding"
}
```

To let the action proceed, you have two choices: omit `decision` from the JSON you print, or exit 0 without printing any JSON at all. The value `allow` does exist elsewhere, in fields nested under `hookSpecificOutput`, such as `permissionDecision` for `PreToolUse`, but it isn't valid for the top-level `decision`.